Seeing `secret/tunnel-setup created` in your terminal means that the setup token for a Claude Enterprise MCP tunnel is now stored in the cluster. These bash or zsh commands, for an install named `mcp-tunnel`, produce that message after you paste the token:

```bash
kubectl -n mcp-tunnel delete secret tunnel-setup --ignore-not-found
(
  printf 'Setup token: '; read -rs TOKEN; echo
  [ -n "$TOKEN" ] && printf %s "$TOKEN" |
    kubectl -n mcp-tunnel create secret generic tunnel-setup \
      --from-file=setup-token=/dev/stdin
)
```

They remove an older copy, read the token, and pipe it into the key `setup-token` of the Secret `tunnel-setup`. The setup component uses the token with the tunnel certificate API, which is in beta.